**Giving Claude the financial files for a reconciliation**

Before Claude can reconcile anything, it needs access to the bank statements and the chart of accounts. The setup begins with downloading Claude Desktop and opening a session in Cowork, Claude's workspace. From there, the choice depends on how the files should be shared. To open up the whole folder of financial files, the user goes to the chat bar and picks **Work in a folder**. To supply particular files individually, the user clicks the **+** button.